**Q: Build's red again. What can Claude do with CircleCI to tell me why?**

With the CircleCI connector, Claude has two routes into a broken build. It can pull the failure logs for a specific build and help you understand what went wrong. It can also dig into the test results for a job to pinpoint which tests failed and why. The first route suits a failure you can't yet place, while the second narrows things down to individual tests. The connector's tools include `get_job_logs` and `list_job_tests`, and the whole investigation happens in conversation rather than through the CircleCI dashboard or CLI commands.